The ¥ sign is listed for two currencies when identifying an SEC filing's reporting currency: the Japanese Yen (also JPY) and the Chinese Yuan (also CNY or RMB). Five other currencies complete the list of seven: US Dollar ($, USD), Euro (€, EUR), British Pound (£, GBP), Swiss Franc (CHF) and Canadian Dollar (CAD, C$). These indicators make up the Common Currency Indicators table in the SEC Filings Data Extraction Reference, from the 3-statement-model skill in Anthropic's anthropics/financial-services repository.